`/clear` is the last step of creating a threat model with the Claude Security plugin in Claude Code. When Claude has finished the work started by `/claude-security:threat-model`, the command that drafts a threat model file for later scans, enter it before running any other command of the plugin:

```text
/clear
```